**Textbook passage: matching reports to audiences with the Claude Code Analytics API**

Two audiences usually consume Claude Code metrics, and the Claude Code Analytics API, part of the Admin API, serves both from one set of daily records.

Executives ask whether the tool pays off. For them the data can drive high-level dashboards showing how Claude Code affects development velocity, supply hard numbers that justify current adoption and support expanding it, and be exported for a comparison with AI coding tools such as Copilot and Cursor.

Engineering managers ask narrower questions. They track how individuals and teams trend in productivity, monitor spending patterns, split costs across teams or projects, and look for the teams and users getting the greatest value from Claude Code. Fields such as `num_sessions`, `lines_of_code.added`, `commits_by_claude_code` and `estimated_cost.amount` (in US cents) are the raw material.

Both audiences should know two boundaries. The first concerns recency. A response contains only data older than 1 hour, a cutoff that exists to keep pagination consistent when results span several pages. A manager checking the current day is looking at figures without the newest hour of activity.

The second concerns coverage. Usage from Claude subscription sign-ins is outside this API. An organization on a claude.ai Team or Enterprise plan can view that usage in the Analytics dashboard in claude.ai, which is distinct from the Claude Code Analytics dashboard in the Claude Console.